**From 93,000 to about 13,000 tokens: which Claude Code command shrank**

About 13,000 tokens of context, where 93,000 had been consumed before, was the reduction reported for one terminal command in the Claude Code release of November 16, 2026. A rejected settings edit also became more concise in that version, 2.1.326, quoting just the changed settings. The command whose context cost fell was `/update-config`.